**Is there a special price for running a dream in Claude Managed Agents? I assumed it had some flat per-job fee.**

A dream is billed by tokens, at the standard API token rates of the model you select for it. In Claude Managed Agents, a dream (research preview) is an asynchronous job that reads a memory store plus past session transcripts and writes a new, reorganized memory store. The model you name at creation determines which rates apply. This Python SDK call, for example, is charged at Claude Opus 5.6's standard rates:

```python
dream = client.beta.dreams.create(
    inputs=[
        {"type": "memory_store", "memory_store_id": store_id},
        {"type": "sessions", "session_ids": [session_a, session_b]},
    ],
    model="claude-opus-5-6",
)
```

Picking a different supported model means paying that model's standard token rates.